**The `owner` object on an organization's plugin marketplace**

The `owner` field in a List Plugin Marketplaces response names either the organization or the member whose personal plugin marketplace it is. For an organization-owned marketplace, the object has `type` set to `organization`. An example marketplace called `engineering-tools` shows this, along with a `default_installation_preference` of `auto_install`:

```json
{
  "name": "engineering-tools",
  "default_installation_preference": "auto_install",
  "owner": {
    "type": "organization"
  }
}
```

The endpoint belongs to the Plugins API, which is open to Claude Enterprise organizations only.